**Server order and streamed messages without code**

Confirming the order in which the server holds a Claude Managed Agents session's events, or checking one event's exact JSON, can be done in the Console by a Developer or Admin, the two roles allowed in. Messages that streamed get their own view, which is limited to those that streamed during the time the page was open. That view is **Deltas**, and it lives in the **Events** tab of the session viewer's Inspector side panel.